For every order, a florist's web shop pastes the same bouquet-care guide into its prompt to Claude, and a small Python file that works out stem counts sits unused in another repository.

Both can become one custom Agent Skill on Claude Platform: a directory of instructions, scripts and resources that extends what Claude can do. Put a file named `SKILL.md` at the top level of the directory, and begin it with YAML frontmatter that holds `name` and `description`:

```yaml
---
name: bouquet-care
description: Writes care cards for bouquets and calculates stem counts.
---
```

The stem-count script and any reference material go in the same directory, beside `SKILL.md`. Uploading this bundle makes the Skill available in the shop's workspace. Messages API requests then name it in the `container` parameter and include the code execution tool, which Skills require.